Getting from a button click to OAuth tokens takes a round trip through Claude's approval page. Someone at the customer's company presses "Link your Claude organization", and the product's back end sends their browser to `auth.claude.com`. After signing in, they approve the app, provided they have the Admin or Billing role in their organization. The browser then carries a one-time code to the back end, which trades it for the tokens and the ID of the connection between the organization and the app. This sequence is how Linked billing, in the Claude Platform OAuth beta, links a paying customer.